While tidying settings, a teammate on a wine-cellar tracking app switches off a permission that looked unused. Soon the job that renews user tokens reports `invalid_client`, and the on-call developer prepares to wipe stored tokens and make everyone log in again.

That step may be unnecessary. In signing in with Claude, a Beta Service whose behavior can change, `invalid_client` on a refresh can come from a failed client assertion, the credential that a non-public client sends to authenticate itself. It can also mean that **Offline access** is off on the app's **Permissions** tab.

The developer should open that tab before deleting anything. If **Offline access** is off, turning it back on makes refresh tokens that were still valid work again. If it is already on, the client assertion is the thing to examine.